A pay period that ends March 31 but pays out on April 4 touches two months. The cash belongs to April, while the wages belong to March if the owner accrues them. This case is called the month-end straddle, and it is caught by comparing a payroll entry's period with the pay date. Choosing the treatment is not left to Claude, which asks the owner which one they use. The example and the instruction are from payroll-prep, a skill in Anthropic's small-business plugin.